Selecting a footer item in Claude Code, such as an agent panel row beneath the prompt, leaves part of your chat shortcuts active. Any chat binding on a key that footer navigation doesn't use still fires, so `Shift+Tab` continues to run `chat:cycleMode`. `Enter` is different: it opens the selected item, even if your `keybindings.json` maps it to `chat:newline` or `chat:queueSubmit` for the chat input. The two keybinding contexts involved are `Chat` and `Footer`.